`ant auth print-credentials --access-token` prints the bare access token of a profile in Anthropic's `ant` CLI, ready for curl or another raw-HTTP script that calls the Claude API. The token is substituted into the `Authorization` header after `Bearer`. This request sends one message to `claude-opus-5-6`:

```sh
curl https://api.anthropic.com/v1/messages \
  -H "Authorization: Bearer $(ant auth print-credentials --access-token)" \
  -H "anthropic-version: 2026-10-21" \
  -H "content-type: application/json" \
  -d '{"model": "claude-opus-5-6", "max_tokens": 1024, "messages": [{"role": "user", "content": "Hello"}]}'
```